A claims supervisor wants one agent to take over the entire review of each claim, and the engineer assigned to her is unsure that every part needs one. Anthropic's forward deployed engineering (FDE) team judges a process step by step, because most real processes use a mix of solution types. In "How Anthropic's engineers turn ideas into AI agents" (December 7, 2026), the team uses this very example: a claim review usually has deterministic steps, a few judgment calls, and a lot of fetching and formatting in between. Where deterministic rules are enough, it recommends writing code. The team also warns of a common failure, which is building an agent for work that turns out to be fully deterministic once someone writes the rules down. The engineer can sort the supervisor's steps this way before scoping anything.